An amateur soccer league wants a process on its own server that keeps picking up fixture-scheduling jobs for a Claude agent. The volunteer developer is about to wrap a one-shot command in a `while true` loop to get that behavior.

The `ant` CLI already has a command for it. Claude Managed Agents (beta) offers two worker commands for a `self_hosted` environment. `ant beta:worker poll` claims work items from the environment's queue and runs each session in process, which matches the league's goal:

```bash
ant beta:worker poll \
  --environment-id "$ANTHROPIC_ENVIRONMENT_ID" \
  --environment-key "$ANTHROPIC_ENVIRONMENT_KEY"
```

The other command, `ant beta:worker run`, handles one session that has been claimed and then exits. It is meant as the entrypoint of a per-session sandbox, so it is the wrong base for the loop.